Condition reports from a used-car auction arrive as loose paragraphs, and a script needs only mileage, color and damage notes from each. The developer fears that a language model will volunteer extras, such as a resale estimate, and break the parser downstream.

Claude Sonnet 5 suits this job because it does not infer requests that the prompt never made. It interprets prompts literally, particularly at lower settings of the effort parameter, which trades capability for speed and cost. The benefit is precision: the model generally performs better on structured extraction (pulling defined fields out of text), in pipelines that need predictable behavior, and in API use cases with carefully tuned prompts.

The same trait means that the prompt has to name everything wanted. If the auction house also needs the number of keys, the developer lists that field explicitly alongside the other three.